Devon is adding long-running report generation to his company's MCP (Model Context Protocol) server. He wants to tell Claude Code how long a job stays available and how often to ask about it. His first attempt puts "check back in ten seconds" in the status text.

MCP tasks, where a server returns a handle that Claude Code polls, have two fields for this: `ttlMs` for how long the server keeps the task and `pollIntervalMs` for the gap between status checks. Both are in milliseconds. Devon sets them in two places, his `tools/call` answer and his `tasks/get` responses. This is the `tools/call` answer:

```json
{
  "resultType": "task",
  "taskId": "build-7f3a9c2e",
  "status": "working",
  "createdAt": "2026-10-22T14:03:07Z",
  "lastUpdatedAt": "2026-10-22T14:03:07Z",
  "ttlMs": 5400000,
  "pollIntervalMs": 10000
}
```

His `tasks/get` responses carry the same two fields, with `"resultType": "complete"`.